**`usage` object of a session thread (Amazon Bedrock)**

`usage` reports cumulative token usage for a thread in the beta Claude Managed Agents API on Amazon Bedrock, and it is null until the thread first runs. The example response for Archive Session Thread shows this shape, covering tokens, cache activity, active time, list cost and server tool requests:

```json
{
  "usage": {
    "active_seconds": 0,
    "cache_creation": {
      "ephemeral_1h_input_tokens": 0,
      "ephemeral_5m_input_tokens": 0
    },
    "cache_read_input_tokens": 0,
    "input_tokens": 0,
    "list_cost": {
      "amount": "2500",
      "currency": "USD"
    },
    "output_tokens": 0,
    "server_tool_use": {
      "web_fetch_requests": 0,
      "web_search_requests": 3
    }
  }
}
```